A data engineer at a logistics firm runs Claude Code from a nightly script and parses the JSON it prints. Some nights, work running in the background starts a second turn, and she needs what Claude answered in the first turn too.

Claude Code 2.1.353 added a field for this. The output of the following command now includes `earlier_results`, which holds the answers of earlier turns when background work starts another turn:

```bash
claude -p --output-format json
```

Her script can read `earlier_results` to collect those first answers. The same release, 2.1.353, also made skills from MCP servers generally available in Claude Code.